# Reviewing a Zoom Video SDK iOS App: Questions and Answers

The partner-built Zoom plugin for Claude, found in Anthropic's knowledge-work-plugins repository on GitHub, has an "iOS Lifecycle Workflow" page in its Video SDK skill. The answers below give that page's guidance in a form suited to checking an existing iOS app.

**What order of stages should a reviewer expect?**
There are seven. The app requests a token, initializes the SDK, registers delegates (the objects that receive SDK callbacks), joins the session, starts and stops local media, renders remote state from events, and finally leaves and cleans up.

**The app starts its local media in the same moment that it asks to join. Does that match the guide?**
It does not. The guide's step reads "Start local media after join success callback," so the app's own media should wait until the SDK has reported a successful join.

**What should the app rely on to know the state of participants and media?**
Participant callbacks and media callbacks, which the guide designates the source of truth. The stage named "Render remote state from events" applies the same rule to display: what the app shows about the remote side of the session is drawn from those events.

**Is leaving the session the whole of the last stage?**
No. The final stage is named "Leave and cleanup," and the guide says that delegates and session resources are to be cleaned up on exit. An app that leaves a Zoom Video SDK session without cleaning up either of them has not completed the lifecycle as the guide lays it out.